An office manager at an architecture studio wants the room-booking board to mirror Zoom: a new entry when someone schedules a call, a correction when it changes, removal when it is deleted, and a live indicator while it runs. She asks the studio's contractor which notifications cover all of that.

The contractor checks the webhooks reference in the Zoom plugin, a partner-built Claude plugin in anthropics/knowledge-work-plugins. It lists five webhook events (notifications sent by Zoom) for a meeting's lifecycle:

- `meeting.created`: meeting created
- `meeting.updated`: meeting updated
- `meeting.deleted`: meeting deleted
- `meeting.started`: meeting started
- `meeting.ended`: meeting ended

The first three keep the board's entries current. The last two switch the live indicator on and off. Creation and start are separate events, so the board's code handles `meeting.created` and `meeting.started` differently.